**Code review: a hand-written refusal retry with the Anthropic Python SDK**

The pull request below sends a fast mode request to Claude Opus 5.5 and retries on Claude Opus 4.8 when the Claude API refuses it. `was_refused` is the team's own helper, not an SDK function.

```python
from anthropic import Anthropic

client = Anthropic()
current_model = "claude-opus-5-5"

def ask(messages):
    response = client.beta.messages.create(
        model=current_model,
        max_tokens=1024,
        speed="fast",
        messages=messages,
    )
    if was_refused(response):
        response = client.beta.messages.create(
            model="claude-opus-4-8",
            max_tokens=1024,
            speed="fast",
            messages=messages,
        )
    return response
```

**Comment 1: the approach is sound, but one step is missing.** Handling a refusal in application code has three parts: spot the refusal, send the request to a second model, and keep the conversation on that second model. Here `current_model` never changes, so the next turn goes back to `claude-opus-5-5`. Record the switch per conversation.

**Comment 2: the retry copies the request unchanged.** Claude Opus 4.8 is acting as the fallback model, meaning the model that picks up a request another model refused, and a request can need changes at that point. In your own retry, delete `speed` to run at standard speed. Keep it only if you have fast mode on the fallback model, along with any beta it needs.

**Comment 3: build `was_refused` on the refusal's fields.** A refusal response has dedicated fields, so check those as Anthropic's refusal response reference describes them.

**Comment 4: other code paths need attention too.** This repository also submits batches and runs Managed Agents. Refusals surface in both, as they do in threads and compaction, and this function covers none of those paths.

**Comment 5: log the outcome.** `response.model` shows which model served the answer, and `usage.speed` shows which speed ran.